An incident-response agent, a ticket triage agent, an autonomous code reviewer and Claude Tag (Anthropic's shared workspace agent) have an identity model in common, according to Jason Clinton, Anthropic's Deputy CISO. Each runs under an identity that is tied to no human, is self-contained, holds least privilege and serves a single purpose, performing exactly one function for the business. On Clinton's agentic identity spectrum, this kind of identity is the system service account.